Elena leaves Claude Code refactoring a billing service in auto mode. On returning, she finds that a tool call was refused, and she types "try that again" by hand.

The hook event `PermissionDenied` lets her react automatically. Hooks are handlers that Claude Code runs at lifecycle events, and this event fires when auto mode denies a tool call, including denials that come without a classifier verdict. Elena registers a hook under the `PermissionDenied` key of the `hooks` object in her settings file. For cases she considers worth another attempt, the hook returns JSON with `hookSpecificOutput.retry: true`, which tells the model that it may retry the denied tool call.

One exception applies: when the classifier produced no verdict, the event still fires, but Claude Code ignores `retry`.